Porting a Claude structured outputs schema from one SDK language to another can change what happens to a field typed as a map, dictionary, or record. In Python or TypeScript, the SDK sends that keyless field as an object with empty `properties`, and Claude can answer only `{}` there. Two SDKs raise an error for the same kind of type instead, and they are the Java SDK and the Ruby SDK.